**Is it true that the claude-cookbooks summarization suite uses a language model as a grader, and not just BLEU and ROUGE scores?**

Yes, that is the job of `llm_eval.py`. The script contains custom evaluation metrics that use language models to assess various aspects of generated text, such as coherence, relevance or factual accuracy. It is one of three custom evaluations in the Promptfoo suite of the summarization guide in Anthropic's claude-cookbooks repository. The other two, `bleu_eval.py` and `rouge_eval.py`, implement the BLEU and ROUGE scores, which compare generated text with reference texts or reference summaries.